A front-end developer at a language school is adding live video lessons to the school's website. To save time, she wants the browser itself to produce whatever credential lets a student into the lesson.

The Video SDK authorization reference in the partner-built Zoom plugin for Claude (in the anthropics/knowledge-work-plugins repository) rules that out. Zoom Video SDK authenticates users joining video sessions with JWT (JSON Web Token) signatures, and each signature is signed with the app's SDK Secret. Producing it in the browser would put the secret in client code, which the reference lists as something never to do. Signatures must be generated server-side to protect the secret.

So she moves the signing to the school's server, where the SDK Secret stays, and the web page receives only the finished signature for the student who is joining.